**Single-exchange `Prompt is too long` messages**

A single-exchange conversation in Claude Code has no earlier turns to summarize, so it cannot be compacted. When the API reports token counts, the `Prompt is too long` message gives the request size and limit and says what dominates. If it is the conversation's own content, start with smaller files or less pasted text. If it is system prompt, tool definitions and attachment content, reduce attached files or tools, or start with less context. Without token counts, the message quotes the provider's error after `the provider said:` or says the size comes mostly from system prompt, tool definitions, or attachments.